After Farah added `DISABLE_TELEMETRY` to her shell profile, Claude Code stopped consulting the stronger model that she had configured for tricky decisions. She uses the Anthropic API directly and changed nothing else.

The missing piece is a feature flag. The advisor tool, Claude Code's deprecated feature for consulting a second model, needs a flag fetched from Anthropic. A session with a variable that turns fetching off, such as `DISABLE_TELEMETRY`, doesn't have that flag. Claude Platform on AWS and Claude Models on Google Cloud (Anthropic managed) are the exceptions that don't need it.

To use the advisor on the Anthropic API without the flag, Farah sets this environment variable and restarts Claude Code:

```
CLAUDE_CODE_ENABLE_DEPRECATED_ADVISOR=1
```

The variable requires Claude Code v2.1.353 or later. It is also the way to keep using the advisor after it turns off in January 2027.